Existing MCP (Model Context Protocol) implementations that label elicitation enum values with `enumNames`, a non-standard array of display names, were not broken by proposal SEP-1330 (created 2025-08-11). The proposal said they keep working through the migration period. That support is temporary: it ends once a protocol-wide deprecation strategy is in place and the older schema is removed. The type that preserves this compatibility is `LegacyEnumSchema`, whose suggested replacement is `TitledSingleSelectEnumSchema`. Because the Final SEP does not reflect later protocol changes, check the current specification and its changelog for the present status of `enumNames`.